It is the middle of a billing month at a game studio, and the engineering lead, Rafael, has approval to pay for the studio's Claude Team plan by the year. He is an Owner of the plan. He assumes that a change made today would sit pending until the current month runs out, and he is about to tell his finance colleague so.

That assumption is wrong. When an Owner or Primary Owner switches a Claude Team plan from monthly to annual billing and clicks "Confirm subscription", the new annual Team plan starts immediately. Rafael should tell finance that the annual plan begins at the moment he confirms. He starts the switch with "Switch to Annual" in the Billing settings or "Switch to Annual plan" on /upgrade. Any unused time on the previous monthly plan is credited.